The recommended self-verification instruction for long-running Claude Fable 5 tasks tells the model to create a way of checking its work, run that check on a recurring interval, and use subagents to compare the work with the specification. Replace `[X]` and `[X interval]` with the interval you want.

```text
Establish a method for checking your own work at an interval of [X] as you build. Run this every [X interval], verifying your work with subagents against the specification.
```